To compare what people produced with Claude against the money spent producing it, an Enterprise admin needs activity and cost side by side. Artifacts created, files edited, and skills and connectors used are among the kinds of output that appear alongside their cost, broken down for each group and each user. That pairing is provided by the analytics dashboard in Claude Enterprise.